**Q: Exact colors and fonts in the sample reportlab table from Anthropic's pdf skill?**

In REFERENCE.md of the pdf skill in anthropics/skills, the header row of the sample quarterly sales table has a `colors.grey` background, `colors.whitesmoke` text, the font `'Helvetica-Bold'` at size 14, and a bottom padding of 12. The body rows have a `colors.beige` background. Two commands apply to all cells: `ALIGN` set to `'CENTER'`, and `GRID` with the values `1` and `colors.black`. The `colors` module is imported from `reportlab.lib`. Here `data` is the list of table rows:

```python
from reportlab.platypus import Table, TableStyle
from reportlab.lib import colors

table = Table(data)
table.setStyle(TableStyle([
    ('BACKGROUND', (0, 0), (-1, 0), colors.grey),
    ('TEXTCOLOR', (0, 0), (-1, 0), colors.whitesmoke),
    ('ALIGN', (0, 0), (-1, -1), 'CENTER'),
    ('FONTNAME', (0, 0), (-1, 0), 'Helvetica-Bold'),
    ('FONTSIZE', (0, 0), (-1, 0), 14),
    ('BOTTOMPADDING', (0, 0), (-1, 0), 12),
    ('BACKGROUND', (0, 1), (-1, -1), colors.beige),
    ('GRID', (0, 0), (-1, -1), 1, colors.black)
]))
```